Tomasz, a platform engineer at a publishing house, has been keeping a hand-edited spreadsheet of what happens in his company's Claude organization. It is always out of date, and he wants Anthropic's side to record the activity for him.

The Compliance API fits, and the switch that starts it also starts the recording. When Tomasz calls `POST /v1/organizations/compliance_settings` on the Claude API with `state` set to `enabled`, two things happen together: the Compliance API is turned on, and capture of organization activity events begins.

```bash
curl https://api.anthropic.com/v1/organizations/compliance_settings \
    -H 'Content-Type: application/json' \
    -H 'anthropic-version: 2026-10-21' \
    -H "Authorization: Bearer $ANTHROPIC_API_KEY" \
    -d '{"state": {"type": "enabled"}}'
```

He does not need a second request to start event capture. The `enabled` state on this Update Compliance Settings endpoint covers both the API and the collection of activity events.